**Questions and answers on the Claude SDK tool runner for Python developers**

The tool runner (beta) is the Anthropic SDK helper that calls the Claude API, runs your tool functions and loops.

*Must I model tool inputs with Pydantic?*
No. `@beta_tool` accepts raw JSON Schema. The same holds for TypeScript, where `betaTool()` works without Zod, and the remaining SDKs use plain structs, maps or classes.

*How do I get the final response?*
Keep the last message the runner yields, since iteration ends when Claude calls no further tools. If you don't need each turn, a one-shot variant such as `runner.until_done()` is available. Most SDKs have one, with names like `runner.runUntilDone()` and `RunToCompletion()`.

*Can I veto a call with `runner.append_messages(message, tool_results)`?*
Not in Python, where the function executes even so. Put the approval check in the function. A `break` out of the loop prevents execution but leaves the call pending, so run `runner.close()` beforehand.

*Can the runner drive async tools, the slow calls answered first with `status: "running"`?*
It can't, so write a manual loop for them.

*In that loop, will async results break preserved thinking?*
Preserved thinking applies a prefix check that changes to earlier content can fail. Both the running results and the late results that deliver the real output get through it. The risk comes from edits. Examples are introducing or modifying the wait tool entry, rewriting a result that precedes a response with a thinking block, and, once a compaction summary exists, dropping or changing a call still running at that point or its most recent result before it. The consequence of failing the check varies by model.